**Q: We keep our brand deck on a shared drive. I figured a skill built with ppt-template-creator could just point to that file and link out to our instructions. Is that how it's meant to work?**

No. The rules of the ppt-template-creator skill, from Anthropic's anthropics/financial-services repository, say that every generated PowerPoint template skill must always bundle the .pptx file in its own `assets/` folder. Its SKILL.md must also be self-contained, with all instructions embedded and no external references, so it needs no reference back to ppt-template-creator either. The generated skill has this structure, with `[company]` filled in:

```
[company]-ppt-template/
├── SKILL.md
└── assets/
    └── template.pptx
```